**I'm adding a new event handler to `drive()` in the Sentry autofix quickstart. Any traps?**

The main one is replay. `drive()` uses a single code path for three situations: a first connect, a reconnect, and a host that has restarted. Each time, it opens the Claude Managed Agents session's stream, replays `events.list`, and then tails new events. Your handler can therefore meet an event it has already processed.

The design rules in the quickstart's `CLAUDE.md` require new event handling to stay idempotent against replay, meaning that seeing an event again causes no repeated effect. The existing example to follow is the `answered` set, which keeps a tool call from being answered twice.